DJs using a set-preparation tool click "go ahead and rename my tracks." The developer wonders where that consent should live, and considers editing the lead agent's setup so that it passes the consent along in each task it hands to the file-tagging helper.

That relay carries no weight in Claude Managed Agents (beta) under the `auto` permission policy. Messages from the primary thread's agent to a subagent don't count as your intent. Your client also posts no messages in a subagent's session thread, so nothing in that thread can stand for what you want.

What the server does take into account is your own `user.message` events. These can lead it to allow a call that it would otherwise deny. The developer should send the DJ's instruction as a `user.message` event from the client, knowing that it can influence the decision without guaranteeing an approval.